Every time someone at a veterinary software firm asks Claude for a mockup, they paste the same note: the brand's teal, the heading font, a description of the form fields. Design lead Ingrid maintains that note and is tired of seeing outdated copies of it.

For Claude Design prototypes that match a product, the recommended route is to set up a design system. A design system keeps the product's colors, type and components in one place in Claude. With it, Claude builds prototypes from the firm's own components instead of drawing lookalikes.

Once Ingrid's organization has set a default design system, Claude uses it for any design the team starts, although each teammate can set their own default or turn the organization's off for themselves. Working from Claude Code inside the repository is the alternative.